The code execution tool documentation holds the list of packages that Agent Skills can use on the Claude API. That list is the limit. A Skill, which is a bundle of instructions, metadata and optional scripts, may rely only on dependencies that come pre-installed and pre-configured, and it cannot install new packages while it executes. A developer who is writing a script for an API Skill should compare the script's dependencies with that list before relying on them.